**Q: New to this part of the Claude API. When reading an eligibility list works, what does the JSON look like?**

A 200 response from the beta Get Eligibility List endpoint is a `BetaEligibilityList` object, which represents one version of the list. Here is an example:

```json
{
  "id": "elst_011CZkZEw1jJdr7oATSiWoB2",
  "created_at": "2026-11-20T17:00:00Z",
  "file": {
    "sha256": "9f86d081884c7d659a2feaa0c55ad015a3bf4f1b2b0b822cd15d6c15b0f00a08",
    "size_bytes": 5641440
  },
  "policy": "efs_edc_20261119",
  "type": "eligibility_list"
}
```

It has five top-level fields: `id` (an `elst_...` value), the `created_at` timestamp, `file`, `policy`, and `type`, set to `"eligibility_list"`. The request is `GET /v1/user_profiles/eligibility_lists/{eligibility_list_id}`, and only platforms that Anthropic has approved for this can make it.